**`sso_restricted_to_scim_directory_members` on `org_idp_connection_updated`**

`sso_restricted_to_scim_directory_members` is an optional boolean-or-null field of the `org_idp_connection_updated` activity, returned by GET `/v1/compliance/activities` in the Claude Compliance API. It says whether, after the change, sign-in with the identity provider connection is limited to the people its SCIM directory lists as active. Primary owners and parent organization owners are excepted from that limit. The field is set only when `action` is `sso_restricted_to_scim_directory_members_changed`.

```json
{
  "type": "org_idp_connection_updated",
  "action": "sso_restricted_to_scim_directory_members_changed",
  "sso_restricted_to_scim_directory_members": true
}
```